`signalHandler` in the Zoom plugin's Video SDK Linux example bot (anthropics/knowledge-work-plugins) is a single function registered for both `SIGINT` and `SIGTERM`. It marks the `BotDelegate` as stopped and quits the GLib main loop, checking first that each exists. Pressing Ctrl+C therefore lets the program continue into its normal cleanup step.

```cpp
void signalHandler(int signum) {
    printf("\nReceived signal %d, cleaning up...\n", signum);
    if (delegate) {
        delegate->stop();
    }
    if (g_loop) {
        g_main_loop_quit(g_loop);
    }
}
```